**Q: I just installed the IP plugin from Anthropic's claude-for-legal repo and haven't set up my practice profile. Can I try the trademark check anyway to see what it does?**

Yes. The `/clearance` skill in the ip-legal plugin has a provisional mode. When the practice profile is still unconfigured, the skill offers it as a choice, and you enter it by saying "provisional." Claude is then instructed to run the trademark clearance normally, using four generic defaults: middle risk appetite, lawyer role, US jurisdiction (USPTO plus common-law), and no playbook. Having no playbook means the skill does the full analysis instead of matching your mark against a list of positions. The result remains a first-pass triage for attorney review and never concludes that a mark is clear.